Claude Tag, Anthropic's beta product for Slack channels, leaves two separate trails. Everything Claude does through a user's personal connector, a tool linked to that user's Claude account, appears in the tool's own log under the user's account, the same way direct-message work does. The channel's own work stays under the channel's service account, which Anthropic describes as the one a security team already follows.